**Deepgram insisted on Claude Enterprise because of its compliance obligations, correct?**

Correct. Deepgram handles customer data under HIPAA, SOC 2, GDPR, PCI-DSS and CCPA, so it requires Enterprise licenses where training is off by default and users cannot change that setting.

The speech-model company made a hard cutover to Claude Enterprise in mid-2026, migrating the entire company. As Anthropic's case study describes it, the setup includes SSO (single sign-on), and retention, tool permissions and MCP (Model Context Protocol) allowlists are managed centrally, with the allowlists scoped to the organization. Accounts for new hires are issued automatically before their first day.